Fable, Mythos and Haiku models also support streaming thinking summaries, the Claude API feature that sends a summary of Claude's thinking when `display` is set to `"summarized"`. Three Fable models are supported: `claude-fable-5-2`, `claude-fable-5-1` and `claude-fable-5`. Four Mythos models are supported: `claude-mythos-5-2`, `claude-mythos-5-1`, `claude-mythos-5` and `claude-mythos-preview`. The two Haiku models are `claude-haiku-5-5` and `claude-haiku-4-5-20251001`.